**Q: I'm about to build on the native Win32 Zoom Video SDK sample. Apart from the audio timing, are there smaller things I should tidy up first?**

Three of them, according to the production quality review in the Zoom plugin's "UI Integration Guide for Zoom Video SDK Windows" in Anthropic's knowledge-work-plugins repository. All three are rated low severity for the ZoomVideoSDK.Win32 sample:

- A global pointer in `main.cpp` has no thread safety. The review says to guard it with a mutex or make it thread-local.
- An arbitrary `Sleep(100)` follows initialization. The recommended replacement is a callback-based readiness check.
- `main.cpp` has no `WM_DESTROY` handler, and the review recommends adding cleanup in `WM_DESTROY`.